A supplier has sent Maryam Khalil, who manages a catering company, a service agreement. She has been discussing it in Claude and now wants a lawyer to mark it up, preferably without moving the work somewhere else.

The General Legal connector, listed in the Claude marketplace, covers that round trip. General Legal is a law firm, and its listing sums the connector up this way: "Submit contracts for attorney review, answer their questions, and get redlined documents back — without leaving Claude."

For Maryam the sequence has three parts. She submits the agreement for attorney review. If the attorneys have questions, she answers them from Claude. When the review is done, she gets the redlined document back, meaning a version with the edits marked. Each of the three steps happens inside Claude.